`/usr/libexec/claude-desktop-ssh` is the folder on an SSH host that holds the preinstalled programs for Claude Desktop SSH remote sessions. A remote session needs two programs on the host: the remote server and Claude Code. An administrator who preinstalls them on a Linux host keeps them in this folder and turns on the `sshHostProgramsPreinstalled` key on devices through device management. Several versions can be in the folder at once, because new releases are installed beside the old ones that devices without the update still need.